A developer of a fleet-maintenance assistant is configuring the helper that saves Idira tokens for Claude calls, and needs to know which socket, folder and audience to enter.

With Idira Secure Workload Access (SWA) and Workload Identity Federation, spiffe-helper reads `helper.conf`. This is the Kubernetes version:

```text
agent_address = "/tmp/swa-agent/public/api.sock"
cert_dir      = "/run/swa-agent/anthropic"
daemon_mode   = true

jwt_svids = [{
    jwt_audience       = "https://api.anthropic.com"
    jwt_svid_file_name = "token"
}]
```

On VMs and bare metal, one line differs: `agent_address = "/run/swa-agent/api.sock"`. The `agent_address` is the SWA Agent's socket. The JWT-SVID, the short-lived identity token, is written under `cert_dir`, so it lands at `/run/swa-agent/anthropic/token`. The `jwt_audience` is the Anthropic audience, the same value as `audience` in the Claude federation rule. Start the helper with `spiffe-helper -config helper.conf`.